**Smaller Claude models and output speed**

Sonnet and Haiku, the smaller Claude models, usually write output tokens faster than Opus on the Claude API. That speed shortens tasks where most of the time goes to generating output rather than to the fixed cost each call carries. In the Claude Cookbook's latency measurements from November 2, 2026, an Opus 5.5 agent at medium effort spent 5.6s per task on output tokens and 1.9s on fixed call time, so it was the kind of workload that a faster-writing model can speed up.